A university research coordinator has a new survey dataset that isn't yet recorded in her institution's data catalog, and several older entries have thin descriptions. She wants to add the new entry and improve the old ones.

Her institution uses Collibra, where such entries are called assets. Collibra's MCP server, listed as a plugin in the Claude marketplace, connects AI assistants to an enterprise data intelligence platform. The listing states that users can create, edit and enrich assets of any type, so the server goes beyond searching. Its asset tools include:

- `prepare_create_asset` and `create_asset`
- `edit_asset`
- `get_asset_details`
- `list_asset_types`

The two creation tools relate to her new survey entry, while `get_asset_details` and `edit_asset` relate to the existing entries that she wants to review and fill out.